Organization roles in a Claude Console organization build on Playground access. `user` stops there. Three roles add one permission each: `claude_code_user` adds Claude Code, `developer` adds managing API keys, and `billing` adds managing billing. At the top, `admin` holds all of those permissions and can also manage users. This list applies to Console organizations only, since Claude Enterprise organizations have a different set of roles.